**Finding the true workspace retention value to note**

The files of an old release are unreliable for the usual workspace retention value during a self-hosted Claude Managed Agents rollback, since the setting may be absent or outdated there. A `0` can mislead too: when it was only temporary, the value that preceded it is the one to record. When nothing turns up, record `0`, except where you are certain no value was ever set. Look for `CMA_SANDBOX_WORKSPACE_KEEP` in the `.env` of the newer release, or get `dispatcher.retentionDays` from every sandbox chart release with:

```
helm get values <release> --namespace <namespace>
```